Untranslated live transcription text never reaches an application callback in the captions example that the Zoom plugin ships for the Windows Meeting SDK. It is only written to the console with an `[Original]` prefix, inside `onOriginalLanguageMsgReceived`:

```cpp
std::cout << "[Original] " << utf8 << std::endl;
```

Text does get handed on in the other message handler. There, a complete message is printed with a `[Transcription]` prefix and passed along as `m_onTranscription(wstr, speakerId)` if that callback is set. That handler is `onLiveTranscriptionMsgInfoReceived`.